A security analyst, Ingrid, is drafting a threat model for her company's AI tools. They use the Model Context Protocol (MCP) and sign in through several identity providers. She asks what happens if a client is tricked about who answered its login request.

MCP proposal SEP-2468 (created 2026-03-25) calls this an OAuth mix-up attack: an attacker causes the client to associate an authorization response with the wrong authorization server. Token leakage or privilege escalation can follow. The proposal treats the threat as realistic because MCP increasingly runs where multiple authorization servers, identity providers and intermediaries coexist, as in Ingrid's setup.

She can record the proposal's mitigation beside the threat: authorization servers SHOULD send an issuer (`iss`) parameter that identifies them, and clients MUST validate it when it is provided. SEP-2468 is Final, so the current MCP specification governs exact requirements.